Tool search is a server-side tool that Anthropic runs, and it is eligible for zero data retention (ZDR), subject to restrictions that apply to Covered Models. On each call, the tool definitions included in the Claude API request are searched in memory. Once the response is returned, nothing from that search is stored. The tool search tool is available on Claude 4.5 and later models.